A team running a Claude API application notices that its grader has drifted and re-calibrates it. Later, some test items saturate, and the team makes them harder. When production shows a failure mode that the tests never covered, the team writes it up as a new case. An eval maintained through these three ongoing changes is being treated as a living suite.